On a mountaintop observatory's network, the image-processing server can make outgoing connections but accepts none from outside. A developer who wants an agent to calibrate telescope frames there has started pricing a tunnel service so that jobs can be pushed in.

No tunnel is needed with a self-hosted sandbox in Claude Managed Agents, meaning an environment whose `config.type` is `"self_hosted"`. Connectivity is outbound-only. A worker process on the server long-polls Anthropic's work queue, opening a request outward and waiting on it for work. Anthropic never dials into the network that hosts the sandbox.

The developer generates an environment key on the environment's page in the Console, sets it as `ANTHROPIC_ENVIRONMENT_KEY`, and starts the worker with `EnvironmentWorker.run()` from the SDK or `ant beta:worker poll` from the CLI. The server only has to be able to reach Anthropic. Tool inputs and outputs still flow to Anthropic's control plane.